**Q: I'm an admin and I'd rather work in the terminal than click through the Console. How do I sign in so that I can change our telemetry destinations from the command line?**

Use the ant CLI, the command-line tool invoked as `ant`, and sign in as an admin with this command:

```
ant auth login --admin --profile otel-setup
```

Anthropic's Claude changelog gave this command on December 16, 2026 as one way to add, change or delete a telemetry destination. The person running it must be an admin. An API key is no substitute for this sign-in, because API keys, including Admin API keys, can only view and test destinations. OpenTelemetry settings in the Console and a service account's `org:admin` token are the two alternatives.